With a Homebrew install of Claude Code, an upgrade has to target the cask (Homebrew package) that you installed, and doing so resolves `Cask 'claude-code@latest' is not installed`. When Homebrew cannot find the Claude Code cask by name, update Homebrew itself. That situation is reported as `Cask 'claude-code' is unavailable: No Cask with this name exists`.